**Q: I've been using Blender for years, and this scene's render times are painful. I suspect I'm spending polygons on things you can barely see in the shot. Can Claude help me find them?**

The Blender connector, used with Claude Desktop, suits this kind of audit. Claude can report every mesh's polygon count next to how large the mesh appears in the active camera's final render, sort the list by polygon count, and flag meshes that are heavy yet small on screen. An example prompt:

"For each mesh in the scene, report its polygon count alongside how large it appears in the active camera's final render. Sort by polygon count and flag anything that's heavy but small on screen."

The result shows where the polygon budget goes relative to what is visible.